Start from one agent reading one contract and look upward. In Claude Managed Agents (beta), that agent occupies its own session thread, which the server created at the point the program needed it. If the program divides its work into stages, the thread belongs to a named stage, called a phase, perhaps "Read the contracts." Threads and phases together belong to one background execution, on the server, of an agent-written program known as a workflow. That execution is the workflow run.